A platform administrator at a research lab already saw spans that the Claude SDK produced in her team's Python code, but she also wanted the records generated on Anthropic's side of each request. She asked where that gets switched on.

It is set up in the Claude Console. In Anthropic's OpenTelemetry export, which is in beta, spans from the API itself are sent after a user adds an OpenTelemetry destination there. The Console's OpenTelemetry page has an "Add destination" button for this, and it lists trace destinations with a status such as Healthy. The destination should be a platform that accepts OTLP, since the export sends traces over that protocol. Once it is added, she can follow spans from the API alongside the SDK spans in the lab's own observability platform.